Moving a workload from direct Messages API calls to Claude's Managed Agents changes how progress is observed. For an agent, session events are the way to follow along. The `thinking` field doesn't exist on an agent, and neither does any display option that would live inside it. As a result, the short streamed lines that a Messages API request gets with `display` set to `"titles"`, the beta feature called thinking titles, aren't available for agents.